**Q: I'm new to this and halfway through my Cyber Verification Program application. A couple of my answers are rough. Can I send it in now and tidy them up afterward, or withdraw it if I change my mind?**

Fix those answers before you send it. An application to Anthropic's Cyber Verification Program (CVP) can be reviewed and edited right up until you submit it. After submission, two options disappear: you can't edit the application, and you can't cancel it.

Read through every answer while it's still editable, and submit when you're satisfied. If the application isn't approved, you can reapply after seven days.